`AnalyticsConnectorChatMetrics`, `AnalyticsConnectorClaudeCodeMetrics` and `AnalyticsConnectorCoworkMetrics` are objects in the Claude platform's organization Analytics API. All three hold activity metrics for a single connector on a given day, and each belongs to one product. `AnalyticsConnectorChatMetrics` covers Claude.ai activity, `AnalyticsConnectorClaudeCodeMetrics` covers Claude Code activity, and `AnalyticsConnectorCoworkMetrics` covers Cowork activity.